`/math-proof:siege`, the multi-agent skill of Anthropic's math-proof plugin for Claude Code, checks a claimed result before accepting it. A judge sub-agent sets a goal and worker sub-agents answer its questions. When a worker's answer holds a complete proof (or disproof) of that goal, two more workers go through that exact text line by line before the judge concludes. If the opening rounds do not get there, later rounds send more workers per round, most aimed at the one step the proof still lacks. The final `proof.md` includes a Status section saying plainly what is and is not proved.